**If Claude spots a hazard while using the breakdown-diagnosis skill from Claude for Manufacturing, where in the answer does the warning go, and why there?**

It goes first, before any diagnosis. The skill instructs Claude: "Never let a diagnostic suggestion precede a safety flag." It calls this a done-when condition and the one non-negotiable ordering rule in the skill.

The reason given is about how the answer gets read. A technician looking at a ranked list of likely causes is already reaching for tools. If the honest answer is "this guard is defeated" or "that is a stored energy hazard," the warning has to arrive before whatever sends the technician toward the machine, not underneath it.